The `.env` file of a Docker Compose install pins the Claude Enterprise MCP tunnel images that you built to trust a forward proxy's certificate authority (CA). `PROXY_IMAGE` selects `tunnel-gateway`, and `TUNNEL_CLIENT_IMAGE` selects `tunnel-client`. Write each value as `<repository>@<digest>`, and set it for every image that you built. Each host also needs you to sign in to your registry.

```bash
PROXY_IMAGE=<repository>@<digest>
TUNNEL_CLIENT_IMAGE=<repository>@<digest>
```